**Q: On default settings in Claude's beta Messages API, a compacted context never goes above 150,000 tokens, since that's the trigger. True?**

False: the threshold is a floor for the closed context, and the context can go past it. Compaction is the server-side request that summarizes a context being closed. When an input-token trigger is in effect, which is the default, with a threshold of 150,000 tokens unless configured otherwise, each `compaction` entry in `usage.iterations` closes a context that had reached at least that threshold. The context can exceed the threshold by the final iteration's output and tool results. So under the default trigger, a `compaction` entry tells you the closed context held 150,000 tokens or more, without giving its exact size.